According to a fintech team's metrics script, engineers write enormous prompts in Claude Code. On inspection, much of the counted text turns out to be the repository's coding conventions, repeated across sessions.

The script reads transcripts from the Compliance API's local session messages endpoint, which serves Claude Enterprise organizations and covers sessions on users' machines. Project instruction files such as `CLAUDE.md` appear there as ordinary user-role content. Skill content also appears when the client sends it as message content, and the transcript does not distinguish it from other user text.

A `role` of `user` on a record from `/v1/compliance/apps/sessions/local/{session_id}/messages` is consequently no proof that a person typed the words. For a fairer prompt-length figure, the developer can compare user text against the team's own copies of its instruction files and skills and subtract the matches, or else label the metric as including them.